`mcp.referent.law` is the address used by a connector that links Claude to a law firm's workspace. Four skills come packaged with that connector: `time-entry` for billable time, `matter-intake` for new clients and matters, `matter-brief` for catching up on a matter, and `billing-prep` for pre-bills. Both the connector and the Claude marketplace plugin that contains all five components carry the name Referent.